The exact-match rule of Claude's prompt caching defines when a request can read a stored prefix. Everything up to and including the block marked with cache control must be 100 percent identical to the cached segment, and that covers images as well as text. Requests that use explicit breakpoints, meaning `cache_control` placed directly on individual content blocks, have one more requirement: the markers have to sit in the same locations from call to call.